**When a migration outgrows the window**

Moving a rowing club's twenty years of spreadsheets into a database takes one very long conversation with an agent on the Claude API. Near the end, the exchange approaches the context window limit. The developer's stopgap deletes the oldest messages, which also discards early decisions about column names.

Compaction is built for conversations likely to reach or exceed that limit. As the conversation gets close, the earlier context is summarized on the server side into a compaction block, so the early part is condensed instead of simply cut.

Two cautions apply. How the application handles `response.content` is critical when compaction is in use, so that code needs checking against the compaction requirements before launch. Compaction also operates within one session only. Decisions that a later, separate session must recall belong in memory, which stores files that persist across sessions.